A postdoc studying fast-growing cells in culture sees that genes for the cell's protein-making machinery account for a big slice of the reads in one population. He asks whether he should discard those cells.

Not on that basis alone, according to the scverse QC guidelines in the single-cell-rna-qc skill of Anthropic's bio-research plugin. The metric is ribosomal content, the percentage of counts from ribosomal protein genes. These genes are found by prefix: 'Rpl' or 'RPL' for the large subunit and 'Rps' or 'RPS' for the small subunit, with the all-uppercase forms used for human and the forms with only a capital first letter used for mouse. Ribosomal content can indicate either cell state or contamination. The guidelines note that a high value isn't always bad, because metabolically active cells have more ribosomes, which may be what the postdoc is seeing.